Whether data must be retained for 30 days depends on which current Claude Platform model an organization calls. The requirement applies to Claude Opus 5.6, and the only way around it is authorization from Anthropic to use that model with zero data retention. It does not apply to Claude Sonnet 5.6. Retention is the one item on the Opus 5.6 list of changes that Sonnet 5.6 does not share.